The create-meeting example in the Zoom plugin's `build-zoom-rest-api-app` skill sends the Zoom REST API this JSON request body:

```json
{
  "topic": "Team Standup",
  "type": 2,
  "start_time": "2025-03-15T10:00:00Z",
  "duration": 30,
  "settings": {
    "join_before_host": false,
    "waiting_room": true
  }
}
```

Four top-level fields hold simple values: `topic`, `type`, `start_time` and `duration`. The `start_time` value is a timestamp in the form `2025-03-15T10:00:00Z`. A fifth field, `settings`, is an object that contains `join_before_host` and `waiting_room`.